**Invesco for Advisors: tools**

The Invesco for Advisors plugin for Claude provides three tools, which its page in the Claude marketplace names under the heading "Tools". In the order given there, they are:

```
get_model_positions
get_models
get_referral_script
```

All three names begin with `get_`. The first two contain the word "model" or "models", and the third contains the words "referral" and "script".